A list of entry points drawn up for a program's default configuration is too narrow for an analysis meant to hold under any configuration. Stage 1 of the Claude Security plugin's attack-surface-analysis pipeline produces that kind of default-configuration list, so the following stage checks every entry on it against the code again and adds the ones that appear only when certain options are set. This is why the Early Reachability Audit counts what it inherits as leads rather than as finished inventory.